AUTONOMAD, the travel plugin for Claude, separates two kinds of help after a trip is booked, according to its marketplace listing. Once the booking exists, Claude can tell the user what changed on the trip, such as a moved flight. Asking Claude to rebook or cancel, which works even mid-trip, depends on adding AUTONOMAD's Trip Concierge.